**I suspect TLS trouble on our Claude Enterprise MCP tunnel. What would I search for, and where?**

Look in the log of the tunnel's proxy, `mcp-proxy`. When the TLS handshake between Anthropic and the proxy fails, the proxy logs one of two messages: `tls handshake failed` or `refused inner TLS handshake`. The handshake is the second point of failure to check, after the tunnel client's connection to Anthropic and before routing to your MCP server. Read the last 15 minutes of the log. For a research preview tunnel in claude.ai, these instructions hold only on release 3.0.0 or later.